**Glossary for Claude Code's model and effort settings**

These definitions follow Lydia Hallie's article "Choosing a Claude model and effort level in Claude Code" (claude.com, July 7, 2026).

**Tokenization.** The first operation performed on a Claude Code request once it reaches the server. Text is broken into pieces, and every piece is mapped to an integer from the fixed vocabulary the model was trained with. From then on the prompt is an array of integers, which is the only form the model sees.

**Weights (parameters).** The numbers that hold everything a Claude model "knows," including TypeScript, popular frameworks and idiomatic Go. Training sets them, and they are read-only by the time requests are sent. A prompt, a CLAUDE.md file or other context cannot change them.

**Inference.** Use of the model after training is done, with its weights fixed.

**Thinking.** The reasoning a user sees streaming before and between Claude's actions. Thinking tokens are generated exactly like other output tokens and stay in context for the remainder of the turn.

**Tool call.** A structured block that names a tool, such as Read or Edit, and gives its arguments. Claude Code parses the block and executes it.

**Text to you.** The plan, the progress updates and the closing summary. Together with thinking and tool calls, it comes from one generation loop, and all three are billed at the same rate.

**Effort level.** The Claude Code setting for how much work Claude does on a request overall. It is broader than "thinking time," extending to the number of files read, the tools used, how much Claude verifies, and how far it pushes through a multi-step task before checking in.